# Worked example: a dev box behind a jump host in Claude Desktop

Priya uses Claude Desktop on macOS and wants Claude Code to run on a Linux machine that she reaches through a jump host, an intermediate machine that the connection passes through. Her `~/.ssh/config` contains this entry:

```
Host devbox
    IdentityFile ~/.ssh/id_ed25519
    ProxyJump bastion
```

**Connecting.** In the **Add SSH connection** dialog, she types `devbox` in the **SSH host** field. Naming the `Host` entry makes Desktop use its `IdentityFile` and `ProxyJump` settings. `CertificateFile` and `ProxyCommand` would be picked up the same way, and Kerberos sign-in would work if her config turned it on for this machine.

**A failed push.** Claude finishes a change and runs `git push`, which fails because the dev box has no Git credential. Desktop's connection differs from `ssh` in a terminal: agent, port, and X11 forwarding are turned off, and any `RemoteCommand` in the config is skipped. With agent forwarding off, Git needs a credential on the dev box itself. Priya sets one up there and starts a new session.

**Following along by phone.** Remote Control lets her continue the session from a phone or browser. She confirms that she meets the Remote Control requirements, sends the new session's first message in Desktop, and only then connects the session to Remote Control. The next task is a long one, so she leaves Desktop running, signed in, and connected to `devbox` while she steps away.